An account manager has a review meeting with a large client coming up and wants to arrive knowing what that client's people have raised lately. His company handles customer conversations in Intercom, and he is unsure whether a connector for it has anything to offer someone outside support.

The Intercom listing in the Claude marketplace names his case. Among the uses it gives for the Intercom MCP Server is preparing for QBRs (quarterly business reviews). The other three uses it names are spotting bugs, shaping the product roadmap and refining messaging.

All four rest on the same thing, according to the listing: the server gives AI tools access to conversations, tickets and user data, which teams can then use in their own workflows. He can connect it with the "Add to Claude" option on the Intercom listing on claude.com.